A purchasing manager at a theater seat-mapping company asks for an exact cost per fix before approving Claude Fable 5.2 for the coding agent. The developer reaches for Anthropic's cost figures on SWE-bench Pro, a software-engineering benchmark, and should label them as estimates.

Anthropic prices these runs the way a customer's organization is metered, counting prior prompt tokens as cache reads and new tokens as 5-minute cache writes. For Claude Fable 5.2, that metering was applied to each attempt's token totals and not to each request separately, which is why the costs are estimates. The figures also come from one run at `low` effort and one at `high`, the model's default effort on the Messages API.

For a number the manager can rely on, the developer should run the company's own tickets through Claude Fable 5.2 and compute cost per completed task from that usage.